**Q: If an analysis agent built from the plugin-dev template hits code it can't make sense of, it's supposed to take its best guess and keep going, correct?**

No, the template says the opposite. In system-prompt-design.md, the agent prompt reference in Anthropic's plugin-dev toolkit, the analysis agent template tells the agent to request clarification rather than guess when code is unclear. It covers two more edge cases. When no issues are found, the agent provides positive feedback and validation. When there are too many issues, it groups them and prioritizes the top 10. The exact wording is:

```markdown
**Edge Cases:**
- No issues found: Provide positive feedback and validation
- Too many issues: Group and prioritize top 10
- Unclear code: Request clarification rather than guessing
```